**True or false: streaming adaptive thinking on the Claude Messages API**

Each statement concerns an Anthropic Python SDK call to `client.messages.stream(...)` with `model="claude-opus-5-6"`, `max_tokens=20000` and `thinking={"type": "adaptive", "display": "summarized"}`.

**1. The `display` key could be dropped without changing the output.**
False. Many models omit the reasoning summary by default, and `"omitted"` is the default on Claude 4.7 and later models and Claude Mythos Preview. Setting `display` to `"summarized"` is what brings the summary into the stream.

**2. Every response to this request includes a thinking block.**
False. Adaptive thinking leaves the choice to the model, so Claude Opus 5.6 may answer without thinking, and the stream then has no such block.

**3. A thinking block, when present, comes ahead of the answer.**
True. In an example response the thinking block occupies index 0 and the `text` block follows at index 1. That response finishes with `stop_reason` set to `end_turn`.

**4. The signature is available when the thinking block opens.**
False. The `content_block_start` event contains `{"type": "thinking", "thinking": "", "signature": ""}`, with both strings empty. The `thinking_delta` events supply the summary text. A `signature_delta` event then supplies the signature, which the API uses to verify the block's integrity, just before `content_block_stop`.

**5. The summary flows continuously while the model reasons.**
False for Claude Opus 5.6 and Claude Sonnet 5.6. On these two models the summary is sent once the reasoning is over, so a pause precedes it. The timing depends on the model, and a summary can also stream while Claude thinks.

**6. An empty `thinking_delta` signals a failure.**
False. On Claude Opus 5.6 and Claude Sonnet 5.6, any `thinking_delta` events that arrive during the pause are empty.